A seller of developer tools has three questions about one prospect: whether it suits his product, what it has been showing lately, and which engineers work there.

The account-research skill in the Common Room plugin maps each question to its own request. "Is this company a good fit?" asks for `about`, `employees`, `subIndustry`, `technologies` and `leadScores`. "What signals is this account showing?" asks for `leadScores`, `researchResults`, `surgingTopics`, `recentNews` and `recentJobOpenings`, where `researchResults` holds RoomieAI research answers.

"Find engineers at this account" queries people rather than company properties. Claude lists Contacts with `companyWebsite` `eq` the domain and a `title` filter. For people who are not in the workspace, it uses `ProspectorContact` with `companyDomain` and `title`.